`transcripts_support` is a `check` value the Admin API's External Storage attach request can report when it refuses the bucket in `transcripts_storage`. External Storage is customer-owned storage for Enterprise Frontier Safeguards (EFS), in beta. The 400 error has `error.details.error_code` set to `storage_verification_failed`, and `error.details.failed_checks` holds one object with this check. On Amazon S3, sending the request again doesn't help, and the object's `message` says why. On Google Cloud Storage, do what the `message` says, then send the request again.